**Reacting differently to each stream event in Ruby**

Printing text as it arrives while treating finished content blocks separately requires telling events apart. With the Anthropic Ruby SDK, loop over the `MessageStream` using `stream.each do |event|` and branch on each event's class. Keep in mind that the API's complete event list goes beyond the SDK's documented types, which cover just those the SDK extends. The classes to match live under `Anthropic::Streaming`.

```ruby
blocks = []
stream.each do |event|
  case event
  when Anthropic::Streaming::ContentBlockStopEvent then blocks << event.content_block
  when Anthropic::Streaming::TextEvent then print(event.text)
  end
end
```